Auditing uploads, downloads, and deletions in the Claude Files API is possible for requests that come from a Developer API key, a CLI sign-in, or the Claude Console, provided the organization has its Compliance API turned on. An upload through `POST /v1/files` is logged as `platform_file_uploaded`. Fetching content with `GET /v1/files/{file_id}/content` shows up as `platform_file_content_downloaded`, and `DELETE /v1/files/{file_id}` produces `platform_file_deleted`. These records appear in the Compliance API's Activity Feed.